`srt-proxy`, the standalone HTTP proxy of Anthropic's Sandbox Runtime, handles mismatched speeds with backpressure and does not buffer the difference. A slow upstream holds back the client's upload, and a slow client holds back the upstream's response. Bun needs extra handling: for a handed-in connection, its HTTP server keeps reading a paused request and reports room to write while the socket's queue grows. Under Bun, the proxy therefore pauses the socket and watches the queue itself.